**GJSON paths as the value of `ant --transform`**

A GJSON path is an expression that selects data from JSON, and it is what the `--transform` flag of Anthropic's `ant` CLI expects. For list endpoints of the Claude API, `ant` evaluates the path against every item in turn, not against the envelope that wraps the items. `--format raw` is the exception: there the path applies to the whole page.

```sh
ant beta:agents list --transform '{id,name,model}' --format jsonl
```

This command, on the beta agents resource, outputs the `id`, `name` and `model` of each agent.